Jonas has written notes on how to query a vendor's system and saved them in that vendor's folder under `providers/` in the Claude for Financial Advisors plugin. No skill names the vendor's quirks, so he asks how his notes ever get picked up.

Two readers in Anthropic's plugin look for them. `source-extract` makes the plugin's reads of a connected system. Before its first call it lists `providers/`, then reads the folder for the system it was sent to. `research-read` searches a connected research platform for the topics a skill hands it, and it follows the same routine for that platform.

What Jonas must get right is the folder name. Provider files live at `providers/<provider>/<job>.md`, with the folder named as the provider's connector is keyed in `.mcp.json`.